Five pieces of information define a pharmaceutical or biologic at the start of a trial protocol in Anthropic's clinical-trial-protocol skill. The user names the product (official or working name), summarizes its mechanism of action, formulation and route of administration in 2-3 sentences, and states the disease or condition to be treated. The user then describes the patient population, for example by age, disease stage and prior treatments, and notes known safety concerns, prior clinical data or mechanism insights. This drug intake list is Step 2 of the Clinical Trial Initialization Skill in anthropics/healthcare.